`skills/oauth/references/granular-scopes.md` is a reference file in the partner-built Zoom plugin, which lives in Anthropic's knowledge-work-plugins GitHub repository. It consists of tables that pair each Zoom API endpoint with its granular OAuth scopes, and it credits developers.zoom.us/docs/integrations/oauth-scopes-granular/ as the origin of the data. Scope names follow the pattern `product:action:resource`, optionally followed by `:admin` or `:master`. One example is shown here.

```
cloud_recording:read:recording_settings:master
```

In that name, `cloud_recording` is the product, `read` the action, `recording_settings` the resource and `master` the suffix.